**Granting a member a higher limit from the shell**

When a member of an organization has asked for a higher spend limit and the request is still pending, it can be granted from a terminal. Put the request's ID in `SPEND_LIMIT_INCREASE_REQUEST_ID` and the key in `ANTHROPIC_API_KEY`, then run:

```bash
curl https://api.anthropic.com/v1/organizations/spend_limit_increase_requests/$SPEND_LIMIT_INCREASE_REQUEST_ID/approve \
    -H 'Content-Type: application/json' \
    -H 'anthropic-version: 2026-10-21' \
    -H "Authorization: Bearer $ANTHROPIC_API_KEY" \
    -d '{"amount": "50000", "period": "monthly"}'
```

Anthropic emails the requester unless `suppress_notification` is set. The URL ending in `/approve` is the Claude API's Approve Spend Limit Increase Request endpoint.